# Picking an Opus version for a desktop automation agent

A team on Claude Models on Google Cloud (Anthropic managed) is building an agent that uses computer use, wants fast mode, and changes `effort` between messages through a system message's `output_config`. Four Opus versions are on the shortlist.

**Claude Opus 4.6** drops out first. Sending `speed: "fast"` returns a 400 on this platform, and the model isn't among those listed for per-message `effort`.

**Claude Opus 5** has per-message `effort` in beta but no fast mode here. Its fast mode exists only on the Claude API, in Messages and Managed Agents.

**Claude Opus 5.5** has both. It is also the only model with fast mode inside Managed Agents on this platform, which matters if the agent runs there. Such a team should note too that Managed Agents webhooks are unconfirmed, and test them unless their documentation page names the platform.

**Claude Opus 5.6** has per-message `effort` in beta, while its fast mode is unconfirmed. It rejects the `computer_20251124` tool version and needs `computer_toolset_20260801`.

Looking outside the Opus line changes the picture a little. Claude Fable 5.2 and Claude Mythos 5.2 have fast mode in Messages API requests and per-message `effort`, and both reject `computer_20251124`, as they do everywhere but Amazon Bedrock. Claude Sonnet 5.6 rejects that version too. Per-message `effort` also covers Claude Fable 5.1, Claude Mythos 5.1, Claude Sonnet 5.6, Claude Sonnet 5.5 and Claude Haiku 5.5, whose fast mode is unconfirmed.

The team selects Claude Opus 5.5. One test remains: computer use is supported on the platform, but beyond those four rejections the accepted tool versions are unconfirmed, so they try their version against Claude Opus 5.5 before shipping.